Two colleagues at a logistics firm in Osaka are discussing a developer conference held in Tokyo. One speaks mostly Japanese, the other mostly English, and they wonder whether both could have followed the same talks in the room.

At Code w/ Claude 2026 Tokyo, both could have. Sessions ran primarily in English with some in Japanese, and live simultaneous interpretation was available in both directions throughout the event. The Japanese sessions were marked on the agenda: "The last mile is the spec" on the Founder stage and "How to integrate Claude into your daily life" on the Builder stage, for example, carried the label "presented in Japanese." The English speaker could have followed those through interpretation, and the Japanese speaker could have done the same for English talks. Office hours, which attendees signed up for in advance, were held in English.